**Worked example: a librarian's session with Claude and the OpenAlex connector**

Suppose a university librarian needs a search on one topic that a colleague can repeat later. The librarian uses Claude with the connector for OpenAlex, an open index of scholarly research. Each step draws on a capability described in the connector's Claude marketplace listing.

**The query.** The librarian asks for a systematic search. Claude writes it in OQL, the OpenAlex query language, and previews how many results it returns along with a sample. Claude then tightens the query and hands over the exact version, which the colleague can reproduce or cite.

**The results.** The listing says each result shows its title, authors, venue, year, citation count, field-weighted citation impact, open-access link and abstract. For one paper the librarian wants to know who funded it, so the full record is needed. Full records include funding, topics, citations by year, and every author with affiliations and ORCID.

**The follow-ups.** The librarian next asks which researchers at the university work on the topic, and which open-access journals in the field have no fees. Both are listed examples of questions from research offices, libraries and funders, as is finding the companies in a country that publish on a technology.

**The tools.** The connector lists 14 tools:

```
analyze_works
claim_author_profile
find_candidate_works
get_entity
get_my_account
get_work
group_works
list_citations
list_my_curations
read_docs
resolve_references
search_entities
search_works
submit_curations
```